**Steering one step with no beta features**

A team that avoids betas can still tell Claude, after a failed build, to fix only the first error. The note rides in the same user message as the build output: `tool_result` blocks first, then a `text` block with the reminder. No `mid-conversation-system-clear-at-2026-08-21` is involved. Old notes accumulate and need no removal, since models with preserved thinking such as Claude Mythos 5.1 follow the most recent one, whereas stripping them would edit history and invalidate later thinking. Sonnet 5.5 should not receive such a block after each tool result.